**Q: Can my MCP client assume a brand-new task always starts as `working`? And what do I hold on to afterward?**

Don't assume it. Under SEP-2663, the Model Context Protocol Tasks Extension proposal (created 2026-04-27, status Final), the task inside a `CreateTaskResult` (the reply announcing asynchronous processing) is the task's seed state. That state typically has `status: "working"`, but not necessarily, so read the status rather than hard-coding it.

The value to keep is `taskId`. Your client passes it in every later `tasks/get`, `tasks/update` and `tasks/cancel` call, for example:

```json
{
  "jsonrpc": "2.0",
  "id": 2,
  "method": "tasks/get",
  "params": {
    "taskId": "786512e2-9e0d-44bd-8f29-789f320fe840"
  }
}
```

SEP-2663 preserves the accepted design, and subsequent protocol changes appear in the current MCP specification.